**Enterprise-managed auth for Claude connectors: the basic model**

A connector links Claude to a third-party service. Without central management, every person authenticates each connector individually. Enterprise-managed auth is an authorization and authentication model that moves this work to an admin. The admin authorizes a connector once for the whole organization, and team members inherit access automatically the first time they log in.

The feature is available on Claude's Team and Enterprise plans. Under it, each connector uses one of two identity sources, meaning the party that tells the connector who the user is:

- **IdP-managed:** the organization's identity provider (IdP) handles the sign-in. This option is generally available.
- **Claude-issued:** Claude handles the sign-in directly. This option is in beta.

Central provisioning does not mean that everyone gets everything. Admins decide which connectors are enabled, which groups or roles receive them, and at what access level, so that different teams get access that fits their work. They also pick the permissions Claude can request when members connect, and they can narrow that set further for individual roles.

One more control concerns personal accounts. An admin can require that a connector only ever connects through managed authorization, which keeps personal accounts out of work tools.

Consider a company on the Team plan that wants its staff to reach a work tool from Claude. Instead of asking each person to complete a separate sign-in for that connector, an admin authorizes it once, chooses the roles that should have it, and limits the permissions. Members in those roles have the connector at first login.